A wedding planner watching her assistant agent rearrange seating notices it has the wrong guest list and has begun emailing vendors. The app's developer needs a way to halt it mid-task without losing the conversation.

The first step on Claude Managed Agents (beta) is to send the `user.interrupt` event by itself. The model response stops immediately. If a tool call is already running, such as an email being sent, that call can complete first. The session then becomes `idle`, unless a workflow run keeps it `running`, and it picks up again when the next message arrives. The planner can supply the correct list in that message and continue.

The app should not present this control as an undo. An interrupt reverses nothing the agent already did or sent, so emails that went out remain sent and changed seating records remain changed.